**Asking for the state that is already set**

A script might ask to disable the Compliance API for an organization where it is already off, or to enable it where it is already on. In the Claude API, a request that names the current value is successful, and the organization's Compliance Settings stay as they were. This is how the `state` parameter behaves in Update Compliance Settings, the endpoint at `POST /v1/organizations/compliance_settings`.